A network issue in the middle of a web search on the Claude API surfaces within that tool's own result block, returned by the API. Claude usually follows up by trying another approach or giving the user an explanation. Because web search is a server tool, run internally, your code doesn't report the failure with an `is_error` result as it would for a client tool.